Weeks ago, computer science student Owen saved a higher reasoning level in Claude Code for a difficult assignment. It has stuck ever since, and he wants to know how to browse the options, jump to one, or undo what he saved.

The `/effort` command handles all three. It controls the effort level, which trades token spend against capability, and it has three forms:

```
/effort
/effort low
/effort auto
```

With no arguments, it opens an interactive slider. Followed by a level name, it sets that level directly. With `auto`, it clears the saved level for the active model, which is what Owen needs.

Claude Code saves levels per model. In an interactive session on his machine, typing `low`, `medium`, `high`, or `xhigh` after `/effort` saves that level as his default, while `max` applies to the current session only.